`the work item carried no sessions token` (Go: `ErrSessionMemoryNoToken`) doesn't always indicate a faulty spawn script. A Claude Managed Agents self-hosted SDK worker (Python, TypeScript, Go) logs it when the per-session `secret` failed to arrive, and that also happens when memory on self-hosted environments isn't enabled for the organization. Forwarding `ANTHROPIC_WORK_SECRET` into the sandbox fixes the spawn-script case. If an in-process worker, one that polls and runs in a single process, still logs the message, contact support.